**Worked example: moving a Ruby thinking request across Opus versions**

Consider a Ruby SDK call written for an older Claude model, one that predates adaptive thinking. It turns on extended thinking with a fixed budget:

```ruby
thinking: { type: "enabled", budget_tokens: 2048 }
```

With `max_tokens: 16000` this is valid on such a model, as 2048 meets the 1024 minimum and stays under `max_tokens`.

**Step to Opus 4.6.** `budget_tokens` is deprecated on this model (and on Sonnet 4.6), and adaptive thinking is the recommended setting.

**Step to Opus 4.7 or 4.8.** The budget is now removed, and sending it draws a 400. The same is true on Sonnet 5+ and on Fable / Mythos 5, 5.1 and 5.2. Deleting the line stops the error, but on Opus 4.7 and 4.8 it also means no thinking, so replace it with `thinking: { type: "adaptive" }`.

**Step to Claude Opus 5.** Omission changes meaning here: without `thinking:`, the request runs adaptive thinking. Effort defaults to `high`.

**Step to Claude Opus 5.6.** The finished request reads:

```ruby
message = client.messages.create(
  model: :"claude-opus-5-6",
  max_tokens: 16000,
  thinking: { type: "adaptive" },
  messages: [{ role: "user", content: "Solve: 27 * 453" }]
)
```

Depth is governed by `output_config.effort`. Its default on Claude Opus 5.6, Claude Sonnet 5.6 and Claude Opus 5.5 is `medium`, so a request that never set effort moves from `high` to `medium` when it leaves Claude Opus 5. To read the result, switch on `block.type`, taking `block.thinking` from `:thinking` blocks and `block.text` from `:text` blocks.